When a user wants stricter currency than a skill author promised, the user's setting prevails. In Anthropic's legal-builder-hub plugin (claude-for-legal repository), users choose freshness thresholds during the cold-start setup, and the hub applies whichever period is shorter, theirs or the author's. A user threshold can therefore shorten how long a skill's verification is accepted, while the author's figure acts as an upper limit. Authors declare that figure in the `freshness_window` frontmatter field.